The "Retrieval entering" line in the verbose trace of the Claude Cookbook "Multi-document agents" notebook (Python, LlamaIndex, published March 2, 2024) names the per-city agent that the top-level query engine selected. A second line, "Retrieving from object ReActAgent with query ...", repeats the question handed to that agent. The notebook creates the engine with `verbose=True` and runs it with Claude Opus 5.5. Reading these two lines confirms whether a question was routed to the intended document.

```text
Retrieval entering Boston: ReActAgent
Retrieving from object ReActAgent with query Summarize about the sports teams in Boston
```